Stable is the Model Context Protocol (MCP) extension stage in which behavior is fixed within a protocol revision, as defined by SEP-3392 (Final, created 2026-09-25). The specification lives at `specification/stable/<name>` in an `ext-<area>` repository. Entry takes a second Extensions Track SEP, after the one required for Beta. Protocol changes are approved by an Extension Maintainer, a maintainer listed in the repository's `MAINTAINERS.md`, and occur only when a new core protocol revision is released. The current MCP specification is authoritative for anything changed since.